**Checking PKCE bootstrap settings before an MDM rollout**

Before pushing bootstrap settings to a fleet, an admin can see which configuration keys the organization's bootstrap server returns once users authenticate through a separate OIDC identity provider with PKCE. On an admin workstation running Claude Desktop, that check is the **Sign in** button on the **Bootstrap config URL** card, which displays the server-supplied keys when authentication succeeds. To hand the settings to device management, the admin clicks **Export** and picks the matching format, for example `.reg` or `.mobileconfig`. Admins who deploy through ADMX type the values into their management console, because an ADMX template carries none.